Audience Strategies, in Anthropic's case study, set out its hopes for later "State of Electronic Music" reports. The team looked forward to incorporating material from previous editions for longitudinal analysis of how the industry evolves. It also expected Claude to help identify research gaps proactively and suggest missing perspectives. Founder David Boyle called the approach "not replacing human expertise but amplifying it," and said that communities that historically lacked resources for professional research can now tell their stories.